**Is there an extra charge for sending a PDF?**

No separate fee applies when a request to the Claude API includes a PDF. A developer pricing out a job that extracts key information from legal documents needs to account for the tokens that the pages use, both as extracted text and as page images. Those requests fall under standard API pricing, which is how PDF support is billed.